**Single-value settings of `allowed_callers`**

`allowed_callers` with one value points Claude toward one way of using a Claude API tool. `["direct"]` guides it to call the tool directly and applies when the field is omitted. `["code_execution_20260120"]` guides it to call the tool only from within code execution, which is programmatic tool calling and requires `code_execution_20260120` or a later tool version. Supported models such as `claude-opus-5-6` are strongly steered to follow the setting, yet neither value is a hard API-level block on direct calls.

```json
"allowed_callers": ["code_execution_20260120"]
```